**Evidence for a skeptical manager**

Yusuf wants an afternoon to rewrite his team's bare-bones Claude prompts. His engineering manager doubts that a few extra lines of instructions change anything and asks for numbers.

One measured example comes from Claude Academy's Claude with Amazon Bedrock course. The task was generating a one-day meal plan for an athlete. A baseline prompt without guidelines received an evaluation score of 3.92. The revised prompt added quality guidelines, meaning a list of qualities the output should have, and scored 7.86, more than double the baseline.

The revision consisted of six numbered lines: include an accurate daily calorie amount, show protein, fat and carb amounts, specify when to eat each meal, use only foods that fit restrictions, list all portion sizes in grams, and keep it budget-friendly if mentioned. Those scores describe that meal plan test, so Yusuf presents them as one example.